Retirement before October 7, 2027 is ruled out for Anthropic's fastest current model. An engineer writing a maintenance calendar for an extraction service can record that date as the earliest possible retirement, while keeping in mind that the commitment reads "not sooner than" and names no fixed end date. The model covered by this commitment is Claude Haiku 5.5, which came out on October 7, 2026 and is requested on the Claude API as `claude-haiku-5-5`.